When a Config value has to be checked or changed inside a particular organization in Claude for Government, who can reach it depends on role. An owner of a different organization cannot, since organization owners are limited to seeing their own. The role that can open every organization's Config page, and make changes there on behalf of the organization, is the tenant administrator.